# What a tool may send back on self-hosted Claude Managed Agents

A tool result is the content that returns to the agent after a tool call. On a self-hosted Claude Managed Agents server, results come from several places, including the workers that you deploy for an environment, your custom tools, and MCP servers. The server treats unsuitable results differently depending on their origin and content, so tool authors need four rules.

**A worker cannot return media by URL.** When a worker's tool result carries an image or a document with a `url` source, the server answers with a `400` error. A worker that renders a chart, for example, cannot hand back a link to that chart as the image source.

**Custom tool text should be short.** Long text in a custom tool result is truncated, and no warning accompanies the cut. A tool that queries an inventory database should therefore return the matching rows that the agent needs and leave out the rest of the table.

**Documents and search results must fit the context window.** If they are too large, the session can end. Size them so that they stay within the context window of the model that the agent uses.

**MCP results have a ceiling of 8 MiB.** The server refuses an MCP tool result that exceeds the limit, and the model reads an error where the result would have been.

| Result | Outcome |
| --- | --- |
| Worker result with a `url` source | `400` error |
| Long custom tool text | Cut with no warning |
| Large document or search result | Session can end |
| MCP result over 8 MiB | Refused, and the model reads an error |